# Questions and answers: consuming a geometry estimate

These answers concern the geometry estimate contract in the claude-for-manufacturing plugin, kept in Anthropic's GitHub repository anthropics/claude-plugins-official. The consumer is the skill that receives the estimate, which is `quote-build`.

**How does a consumer know whether an estimate is approved?**
It reads the `approval` fields. Rule 8 of the handoff contracts has the consumer take the recorded state instead of deducing approval from context.

**Which states can it find?**
There are three. `approval.status` is a required enum whose values are `draft`, `confirmed` and `declined`.

**What accompanies a status other than `draft`?**
Two fields become required. `approval.by`, a string or null, names the estimator who ruled. `approval.at`, a timestamp with a time zone or null, gives the moment of the ruling and follows rule 4 of the contracts. The requirement covers a declined estimate as much as a confirmed one.

**What does an estimate look like before anyone has ruled on it?**
The contract's worked YAML example, made of sample data, ends this way:

```yaml
approval:
  status: draft
  by: null
  at: null
  note: null
```

**What else does that example contain?**
It describes a part on path C2, where the model is built from a drawing, in this case in Fusion. Header fields such as `contract_version`, `site` and `geometry_path` open it. The sections then run in this order:

1. `model`
2. `stock`
3. `datums`
4. `features`
5. `setups`
6. `operations`
7. `tolerances`
8. `unreadables`
9. `questions_for_estimator`
10. `cost_down_proposals`
11. `approval`

**Does a complete estimate count as approved?**
Completeness does not set the state. The sample has an empty `unreadables` list, which means that everything on the drawing was read, and its status is still `draft`.